**From a supplier's endpoint list to IAM actions: a translation walkthrough**

A software supplier sends the list of routes that its product will call in your Claude Platform on AWS account. Access there is controlled by AWS IAM, so each route has to become an action with the prefix `aws-external-anthropic`.

```text
POST /v1/messages
POST /v1/messages/count_tokens
POST /v1/messages/batches
GET  /v1/messages/batches/{id}
GET  /v1/messages/batches/{id}/results
POST /v1/files
GET  /v1/files/{id}
GET  /v1/models
```

Lines one and two become `CreateInference` and `CountTokens`. The supplier notes that some of its messages carry the `anthropic-beta` header. That adds nothing, because an action also authorizes the beta variant of its route.

The three batch lines collapse into two actions. `CreateBatchInference` submits the batch, and `GetBatchInference` covers both the metadata read and the results download.

Uploading is `CreateFile`. The supplier lists only the metadata route for files, but `GetFile` also authorizes `GET /v1/files/{id}/content`, so the product will be able to download file bytes.

The last line reads a collection, which calls for a plural `List` action: `ListModels`. Should the supplier add other collection reads later, the same pattern gives `ListFiles` (`/v1/files`), `ListSkills` (`/v1/skills`), `ListBatchInferences` (`/v1/messages/batches`), `ListUserProfiles` (`/v1/user_profiles`), `ListAgents` (`/v1/agents`) and `ListSessions` (`/v1/sessions`). CloudTrail records these seven `List` actions as Data events.

Eight routes have produced seven actions. A `Get*` wildcard would be shorter than naming `GetFile` and `GetBatchInference`, and it would likewise permit downloading file content and batch results, along with every other `Get` action.